Appeal rights in a denial letter are one example of the regulatory disclosures that a template author should confirm are included. Authors are further advised to swap the placeholder letterhead for their organization's letterhead and to keep distinct templates for each payer type: Medicare, Commercial and Medicaid. This guidance comes from the notification letter template guide for the Prior Authorization Review skill, a Claude Code skill for payer organizations in anthropics/healthcare.